Little new vocabulary awaits a developer who has shipped an agent with the Claude Agent SDK and now wants Anthropic's infrastructure, not a self-operated process, to run it. That developer already works with agents, tools and sessions, and the remaining job is mostly finding the API-side counterpart of each SDK configuration object. The product at the other end of this move is Claude Managed Agents, in beta on the Claude API, Amazon Bedrock (where some migration details differ), Claude Platform on AWS, and Claude Models on Google Cloud (Anthropic managed).